**Natural Language or Python: Comparing the GoodMem Plugin's Two Modes**

The GoodMem plugin, which supplies memory infrastructure for AI agents, can be used with Claude in two ways. They differ in what Claude does with a request.

| | Direct operations | Generated scripts |
|---|---|---|
| What you do | Describe a GoodMem operation in natural language | Ask Claude to write Python with the GoodMem SDK |
| What Claude does | Invokes the underlying MCP tools | Generates Python scripts |
| Purpose | Creating embedders, managing memory spaces, storing documents, running semantic searches | Building complete RAG pipelines and retrieval applications |
| Related reference | `/goodmem:mcp`, the full MCP tools reference | `/goodmem:python`, the Python SDK documentation |

**Direct operations** rest on the plugin's MCP (Model Context Protocol) tools. There are 41 of them in 10 functional namespaces, and they reach across embedder management, memory spaces, semantic retrieval, LLM and reranker registration, OCR and administration. Three example prompts from the GoodMem listing describe operations of this kind: "Create an embedder using OpenAI text-embedding-3-small", "Create a memory space called 'project-docs' and ingest this file", and "Search my memories for authentication error handling".

**Generated scripts** fit the goal of building an application, such as a RAG (retrieval-augmented generation) pipeline, which fetches stored material to inform a language model's answer. The listing's example for this mode is "Write a Python RAG pipeline using the GoodMem SDK".

A third slash command, `/goodmem:help`, provides setup guidance.